A mobile developer hops between several models during the day in Claude Code. Each time she tries another one, she has to set again how early the conversation gets compacted, and she'd prefer a single number for all of them.

The `autoCompactWindow` key in a settings file sets the auto-compact window, the fill level of the context window at which Claude Code compacts, for every model. She adds it to `~/.claude/settings.json`:

```json
{
  "autoCompactWindow": 200000
}
```

If one model seems to ignore the number, the likely cause is a size she saved earlier with `/autocompact`. Within the same file, a window saved for a particular model with that command wins over `autoCompactWindow` for that model. The other models follow the shared key.